**How the Claude Code supervisor reconnects, and where it logs**

After a restart, the supervisor that hosts Claude Code background sessions needs to know which sessions were running in order to reconnect. It keeps that list in `~/.claude/daemon/roster.json`. Someone looking for the supervisor's log finds it one level up, at `~/.claude/daemon.log`. These files belong to agent view, which is in research preview, and they sit under the Claude Code config directory: `~/.claude` unless `CLAUDE_CONFIG_DIR` names a different one.